Midway through a chat about collision coverage, a driver asks an auto insurer's assistant for a lasagna recipe. The developer's current fix is a blocklist of words, which ends such chats with an abrupt error.

Anthropic's car insurance support example for Claude Platform treats this as conversation management, one of the tasks planned for Claude. It has two parts: staying on the topic of car insurance and redirecting off-topic questions back to relevant subjects. When a customer asks something unrelated to insurance or cars, Claude clarifies that it does not discuss unrelated topics and steers the user back to car insurance.

The developer removes the blocklist and defines this behavior as its own task, then prompts and evaluates Claude on it. The intended reply to the recipe request declines the subject and returns to the collision coverage question.